The wait between a prompt arriving at a language model and the first unit of output being generated can be measured by itself. Its length can be affected by how complex the prompt is, how large the model is, what the hardware is capable of, and the condition of the network. Since that first unit of output is a token, the performance metric is called time to first token, abbreviated TTFT.